Editors at a trade publication spend hours checking each percentage and each statement about regulations before an article goes out. Gareth, who builds their editorial software, wants an endpoint that takes a draft and checks those claims against current online information.

Claude's web search server tool can power this kind of fact-check endpoint in a production app, verifying every numeric and regulatory claim in a draft against the live web. Anthropic runs the search and returns results with citations, so a feature that might otherwise take weeks begins with one declaration in the `tools` array of `messages.create`: `{"type": "web_search_20260209", "name": "web_search"}`.

One caution applies to the design. A claim that has been validated on the internet is not necessarily true, so Gareth's editors should always double-check Claude's work before they publish.